The order of display in "Streaming thinking summaries", an Anthropic example for Claude Platform, is summary first and answer second. The application shows the summary of Claude's thinking (the work Claude does before it answers) while that text is arriving, and Claude's answer follows it. This differs from the `display` value `"omitted"`, under which the API sends no thinking text ahead of a streamed answer, so the answer can start sooner. The full thinking is billed with any `display` value.